Wanting a staging variant of an agent, a developer at a weather-data company reuses the production file `agent.yaml`, which sets `name` and a `tools` list. He adds two flags: one to rename the agent and one that he expects to add an extra tool.

```sh
ant beta:agents create --name "Forecaster (staging)" \
  --tool '{type: custom, name: search_docs, description: Search the docs, input_schema: {type: object, properties: {query: {type: string}}}}' \
  < agent.yaml
```

The Anthropic CLI, `ant`, merges a stdin body with flags, and a flag wins over the same top-level scalar or array field. The rename works as intended. The tool flag doesn't append, though: any flag for an array field replaces the stdin array entirely, so the request carries only `search_docs`. To keep the full set, he lists every tool in the YAML body or passes each one as its own `--tool`. Object fields such as `model` are outside this rule and belong in only one place.